**Q: Can I count on a Managed Agents workflow being able to read the clock? I'd like expiry checks in my run to use the real date.**

It works today, without a guarantee. The agents in a dynamic workflow run of Claude Managed Agents (beta) don't know the date or time, but the workflow itself can currently read a clock, which is in UTC. The API doesn't promise that behavior, so bear that in mind before depending on it long term.

To use it, add this to the system prompt of the agent that starts runs:

```text
Take the current time inside the workflow and give the date and time to every agent.
```

Since the reading happens inside the workflow, the approach also works for an agent that has no `bash` tool.